"Memory store" and "memory" name two levels in the Claude Managed Agents beta for persistent agent knowledge. The store is the collection: it belongs to a workspace and contains text documents optimized for Claude. A memory is a single one of those documents, addressed by a path like `/formatting_standards.md`. Access is not limited to the agent. A developer can read and edit any memory directly, through either the API or the Claude Console, which makes tuning, importing and exporting possible.